A developer looking for end-to-end tutorials on Anthropic's hosted agent runtime can find both applied cookbooks and guided tutorials in one place on GitHub. The applied ones build complete agents, and the guided ones walk through the API by way of realistic workflows. Together they make up the Claude Managed Agents cookbooks, which are kept in the `managed_agents` folder of the `anthropics/claude-cookbooks` repository.